`zoom-meeting-sdk-linux_x86_64-{version}.tar` is the archive that contains the Zoom Meeting SDK for Linux, with `{version}` standing in for the SDK version. The Linux guide in the Zoom plugin for Claude makes getting it the first quick-start step: download it from the Zoom Marketplace at https://marketplace.zoom.us/ and extract it. The later steps of the quick start copy SDK files into a demo project.